**Claude Opus 5.6 sometimes under-thinks my planning prompts. Is there a dial for depth?**

Yes, the `effort` parameter. Claude Opus 5.6 uses adaptive thinking, in which Claude decides when and how much to think, and a request steers the depth with an effort level rather than a number of tokens. It goes inside `output_config` in the Messages API request:

```json
"output_config": {"effort": "high"}
```

Five levels exist. Ordered from the least thinking to the most, they are `low`, `medium`, `high`, `xhigh` and `max`. Move up the scale for more thinking and down for less. Support for the top two, `xhigh` and `max`, varies by model, so confirm that your model supports them before sending either one.